A recording state in the Zoom Video SDK for Web appears in two notations in the Zoom plugin's cloud recording guide: as strings such as 'Recording' and 'Paused', and as `RecordingStatus.Recording` and `RecordingStatus.Paused` from `@zoom/videosdk`. The guide's example code accepts a match on either notation when testing the current status:

```javascript
isPaused() {
  return this.currentStatus === 'Paused' || 
         this.currentStatus === RecordingStatus.Paused;
}
```

This double comparison is used by both `isPaused()` and `isRecording()` in the example `RecordingManager` class.